**How to test the effect of goal framing in Claude**

This exercise comes from "Set a clear goal for you and for the AI," a lesson in the Claude Academy course AI Fluency for Scientists (beta). It rests on one idea: the way you frame your goal changes how the AI approaches the problem, so stating both your own goal and your goal for the AI helps you get the help you are after.

1. Open claude.ai in three browser tabs, each with its own chat.
2. Write a prompt that names your role, your field, your goal and Claude's goal. For the second tab it reads:

```
I'm a [your role] and my work focuses on [your research area]. My goal is to accelerate my work using AI. Your goal is to make me a step-by-step plan.
```

3. Send the same prompt in the other two tabs with only your goal changed. In the first tab, your goal is to learn more about how AI works. In the third, it is to improve the quality of your work using AI.
4. Compare the three plans that come back.
5. In the third tab, keep your own goal but give Claude a new one:

```
Actually, your goal is to give me a list of five experiments I can try to use AI to improve the quality of my work, with a clear hypothesis for each.

Base them on what I want from AI: [what you want AI to help with, and what you will keep]
```

The last step shows that Claude's goal can be revised during a conversation, as your view of what will be most helpful takes shape.